**Our gateway's upstream keeps refusing pre-release features from Claude Code, and we can't pass everything along. Is there an off switch?**

Have developers set this environment variable:

```
CLAUDE_CODE_DISABLE_EXPERIMENTAL_BETAS=1
```

Pre-release capabilities can come in two halves: an `anthropic-beta` header value and the body fields that pair with it. The variable is meant for cases where your LLM gateway or its upstream rejects either half and you can't forward both. With it set, Claude Code stops sending pre-release capabilities along with their paired `anthropic-beta` values.

It isn't a total switch. Some `anthropic-beta` values remain, such as those for extended context, interleaved thinking and effort, and the OAuth value that subscription authentication requires.